**Q: I configured a custom scope for the Claude Office add-in and now I see `entra_scope requires graph_client_id`. I take it the scope setting can't be used on its own?**

That's right. The message appears when `entra_scope` has been set without `graph_client_id`. Access tokens for a custom scope must be issued by your own Entra app rather than the default one, so the debug command in Anthropic's claude-for-msft-365-install plugin says to set both values. The build script enforces the same rule and rejects a configuration that has `entra_scope` but no `graph_client_id`.